**Session recordings at a hosted browser provider**

A session recording, where a hosted browser provider makes one, is an additional copy of all that Claude saw and typed, and the provider's retention terms govern it. Developers using such a service with the beta browser toolset in the Claude Python or TypeScript SDK also hold two secrets: the provider's API key and the session's connection URL, which can embed a key. Neither belongs in logs, tool results, or error text.